**Q: Checking my memory: the `/validate-data` documentation template wants a timezone on the time period, not just start and end dates, correct?**

Correct. In the analysis documentation template from the `/validate-data` skill of Anthropic's Data Analyst plugin, the time period is defined by start date, end date and timezone. The Definitions heading also states exactly how each metric is calculated and how segment membership is determined. Under Data Sources, tables carry an "as of" date and files note where they came from:

```markdown
### Data Sources
- Table: [schema.table_name] (as of [date])
- Table: [schema.other_table] (as of [date])
- File: [filename] (source: [where it came from])

### Definitions
- [Metric A]: [Exactly how it's calculated]
- [Segment X]: [Exactly how membership is determined]
- [Time period]: [Start date] to [end date], [timezone]
```